Diego opened two terminals on the same repository, with one Claude Code session building a login feature and another fixing a search bug. Both touched a shared routing file, and one session's edits overwrote the other's.

Two Claude sessions working on the same files lead to conflicts. Worktrees solve this in Claude Code by giving each session its own independent file tree, so parallel agents on one codebase can't clobber each other's changes. Diego starts a session in a new worktree by giving the worktree a name:

```
claude --worktree feature-auth
```

In the second terminal he picks another name for the search fix:

```
claude --worktree fix-search
```

Each session now edits its own copy of the routing file.